# Configuration review: a Claude Desktop profile change for SSH sandbox handling

**Proposed change.** An administrator wants Claude Desktop SSH sessions only to warn for now when a host's sandbox can't start, and to switch to refusing later. The keys, listed as name and value, go into a new device management profile:

```text
sshHostSandboxUnavailable = Warn
allowedEgressHosts        = *
allowedWorkspaceFolders   (unset)
```

**Comment 1: the capital letter reverses the intent.** `sshHostSandboxUnavailable` takes `refuse` or `warn` in lower case. Every other non-empty value is read as `refuse`, so `Warn` means refusing. Fix the spelling before rollout, since after a change to this key Claude Desktop can be expected to ask users to restart, SSH users or not.

**Comment 2: confirm where configuration is delivered from.** If a bootstrap server or the Enterprise Admin Console supplies it, Claude Desktop drops this profile's value and the key belongs in that source. If neither does, this small profile is risky, because a profile that sets the key replaces the local configuration. It must carry the whole configuration.

**Comment 3: the planned `refuse` would stop nothing.** With `*` in `allowedEgressHosts` and no `allowedWorkspaceFolders`, the configuration asks for no sandbox, and sessions still run under `refuse`. On a device configured only by the local configuration file, an unset `allowedEgressHosts` doesn't turn the sandbox on by itself either. Both keys affect far more than SSH, so read their entries before changing them.

**Comment 4: devices that move.** Once a device moves to an admin console organization, a `refuse` from its profile, or from the profile's bootstrap server, no longer applies.